**Keeping reasoning intact when replaying saved conversations**

A team that saves Claude Sonnet 5.6 conversations under one account and resumes them under an unrelated one loses the saved reasoning, even though the requests can succeed. The Messages API removes the blocks that hold it whenever the calling account is neither the one that created them nor linked to it. Routing each saved conversation back through the account where it began avoids the loss. The underlying rule is that Claude Sonnet 5.6's thinking blocks are tied to their account.